**`ANTHROPIC_GOOGLE_CLOUD_LOCATION` can select the platform in `ant`**

`ANTHROPIC_GOOGLE_CLOUD_LOCATION`, once set, makes the `ant` CLI use Claude Models on Google Cloud (Anthropic managed), just as setting the project or the workspace ID does. Any one of the three is enough, by variable or by flag; `--google-cloud-project` and `--google-cloud-workspace-id` are the flags for project and workspace. `GOOGLE_CLOUD_PROJECT` alone has no such effect. The location should stay `global`. Use `ant` 1.43.0 or later, since versions before 1.39.0 ignore these settings.